# Worked Example: Reordering a Merv 11 Filter

The inventory-planner skill in Anthropic's small-business plugin requires every reorder line to show its work. Its example template is a filter bought from the vendor Ferguson:

```
Merv 11 filter, 20x25x1        SKU FLT-2025
  Velocity      4.1/day (28d), 5.8/day (7d) — running hot
  On hand       38 units, none inbound
  Runs out      6.6 days of cover on the 5.8 rate (38 ÷ 5.8)
  Lead time     3 days (Ferguson) + 7-day buffer
  Status        ORDER NOW
  Sized on      4.1/day, the 28-day rate — the 7-day spike is one week old
  Target        258 units — 63 days (60 + 3 lead) × 4.1
  Order         240 units (258 − 38 on hand = 220, rounded up to 6 cases of 40)
  Cost          USD 888 at USD 3.70/unit
```

Velocity means units sold per day, and this block carries two rates, each labeled. The run-out figure uses the fast rate, 5.8 a day, because being late loses the sale. The order uses the slower 28-day rate, 4.1 a day, because one week of strong sales is not a reason to buy a pallet. If the owner believes the spike is real, they say so and the order is resized in one step.

The target comes from `(60 + lead_time_days) × sizing_velocity`, where `sizing_velocity` is the 28-day rate: 63 days × 4.1 gives 258 units. Subtracting stock on hand and units on order leaves 220.

Filters come in cases of 40, so 220 rounds up to 6 cases, or 240 units. Rounding up is allowed only when it does not overshoot 90 days of cover at the sizing velocity. The check adds stock on hand to the order and divides by that rate: 38 + 240 = 278 units, about 68 days at 4.1/day. That is under the ceiling. Had the result exceeded 90 days, the order would drop to 5 cases and the line would say why.